After a bad night, Hassan, who supports a multiplayer game's servers, learns that an urgent message sat unanswered while bots and stray emoji piled up beneath it. He wants a clear rule for when someone has really taken ownership.

The `oncall-setup` skill in Anthropic's oncall-kit repository settles this in Phase 2 (Interview). When Claude posts a page-severity finding and @-mentions the routed owner, an acknowledgment is an explicit affirmative from a human: "ack", "on it", or the team's designated reaction from a person. Bot posts, alert traffic and passive emoji do not count.

The skill suggests a default of 15 minutes before escalating to the team's escalation handle. The human sets both the clock and the ladder of who is contacted next. Without those answers, the kit's Claude never re-pings on its own.